`str_replace` is the editing command of `text_editor_code_execution` in the Claude API's code execution tool. Claude passes the file's `path`, the text to replace as `old_str`, and the replacement as `new_str`:

```json
{
  "command": "str_replace",
  "path": "config.json",
  "old_str": "\"debug\": true",
  "new_str": "\"debug\": false"
}
```

The outcome is a `text_editor_code_execution_str_replace_result` containing `old_start`, `old_lines`, `new_start`, `new_lines`, and `lines`, the last of which presents the change in diff format.